**Shared with you** is the section of the Plugins tab in Claude's Customize menu that lists plugins a colleague has shared, which is possible on Team and Enterprise plans. A plugin is a package of skills, connectors and sub-agents. Each shared entry carries its owner's name and starts switched off, so nothing changes until the recipient turns it on. After that, its skills behave like the skills of any other installed plugin. Recipients should review a shared plugin before enabling it, just as they would any plugin from outside Anthropic.